**Q: Surely if someone just says hi or mashes the keyboard, Claude drops back to a normal text reply even with `tool_choice` on `any`?**

It doesn't. With the Claude API setting `tool_choice={"type": "any"}` on `claude-haiku-5-5`, Claude calls one of the provided tools for small talk and nonsense too. The SMS chatbot in the Claude Cookbook "Tool choice" notebook (published May 15, 2024) tried both. For "Hey there! How are you?", Claude Haiku 5.5 replied through `send_text_to_user`, the tool that texts the user. For "askdj aksjdh asjkdbhas kjdhas 1+1 ajsdh", it used the same tool, saying it wasn't sure it understood and asking what the user needed help with.

This forced setting isn't available everywhere: Claude Opus 5.5, Claude Sonnet 5.5, and Claude Fable 5.1 answer it with a 400.